**One automated workflow can break a policy promise**

Consider an AI policy that states "we always have a human review AI outputs." As soon as the team ships a single automated workflow, the statement is broken. Suggested policy text should for that reason stay away from commitments the team is unable to honor. The example and the rule drawn from it are part of the suggested language quality standards that guide Claude in `policy-monitor`, a skill of the AI Governance plugin `ai-governance-legal` in the anthropics/claude-for-legal repository.